Automatic pagination in the Anthropic Python SDK applies to `client.organization.workspaces.list`, the Admin API call that lists Claude Platform workspaces. Iterating over the result fetches further pages as they are needed, so `limit=10` sets how many workspaces arrive per page and does not cap the total. Passing `include_archived=False` leaves archived workspaces out. The call requires Admin API credentials.

```python
import anthropic

client = anthropic.Anthropic()

for workspace in client.organization.workspaces.list(limit=10, include_archived=False):
    print(f"{workspace.id}: {workspace.name}")
```